Four weeks at most for a project that would previously have taken 12: this example illustrates a target of finishing work in 3 to 5x less time, with AI as the means. It is a challenge put to a whole team rather than a measured result. DoorDash co-founder Andy Fang told Boris Cherny on Office Hours that he posed it once Claude adoption had spread across the company and throughput had, in his description, increased massively.